# The repair counter: an analogy for async tool calls

A customer hands a bicycle to a repair shop. In one shop, the customer must stand at the counter until the repair is done. In another, the clerk says "we're on it," and the customer goes about the day. Async tools on the Claude Messages API turn a slow tool into the second kind of shop, with Claude as the customer and the application as the clerk.

An ordinary call gets exactly one result, and everything halts until it comes. An async call gets several. Take `claude-opus-5` asking for a long build. It sends a `tool_use` block, and the application starts the build and replies with a `tool_result` marked `status: "running"`. Sitting in the `user` message directly after the call, this reply is the *first result*. Its status keeps the call open.

Claude Opus 5 is now free to run errands: it can use other tools, explain to the user what is under way, and handle the user's next message. Once the errands run out, it can call the wait tool, which the application declares in `tools` and answers. It may also end its turn, perhaps to reply to the user. The build call survives both.

Any further message from the clerk about the same bicycle is a *late result*. "Still working" is a progress update, and the finished outcome arrives late too. What separates them is the `status` field: a `tool_result` that isn't marked `"running"` is final and closes the call. After that outcome arrives, Claude answers.